**Worked Example: An Illustrator Registers a Drawing with spArxx.io**

Consider an illustrator who has finished a drawing and wants a record of having registered it first. spArxx.io describes itself as a tool for this kind of user: a human creator who wants to register and protect what they brought into existence. The illustrator is already talking with Claude and has the spArxx.io connector attached. That connector is built on MCP, the same open standard Claude uses for secure, authenticated tool access, so every step below happens inside the conversation, with no app-switching.

*Checking the balance.* The illustrator first asks Claude to check the account balance, one of the tasks that the connector lets an AI perform.

*Registering.* Next comes a request to register the drawing. What spArxx.io returns is a timestamp, which it defines as the creator's independently verifiable record of having registered the work first. Like every spArxx.io timestamp, this one anchors to the Polygon blockchain.

*Retrieving and verifying.* Later the illustrator asks Claude to retrieve the receipt and verify the blockchain anchor. According to spArxx.io, the timestamp remains independently verifiable forever after, and checking it requires no trust in spArxx.io beyond the public chain itself.

Throughout the exchange, Claude has six connector tools available. Three have names that begin with "get": `get_balance`, `get_evidence` and `get_pricing`. The other three are `create_timestamp`, `list_evidence` and `verify_certificate`.